**Reviewer comments on a draft preserved-thinking report**

The draft concerns an FAQ widget that is moving to Claude Fable 5.1 on the Claude API. Preserved thinking requires each replayed `thinking` block to match the conversation recorded in its `signature`. The author replayed captured requests with the script `drop_block_probe.py` and wrote:

> "We replayed last month's traffic and no thinking blocks were dropped. The harness passes."

**Comment 1: which model produced the capture?** Last month's traffic may predate the move. If those blocks came from a model without preserved thinking, they carry no conversation record, and the replay could not have shown a prefix break under any harness. Please paste the model ids that the probe prints, and recapture on Claude Fable 5.1 if they differ.

**Comment 2: how many blocks were replayed?** The draft gives no count. Count the `thinking` blocks in the captured assistant turns before replaying. Running the probe with `--dry-run` prints the number it will replay and sends nothing.

**Comment 3: this traffic is likely to be light on thinking.** A visitor who asks one question and leaves generates only a first request, which by definition replays nothing. Follow-ups are short, and an adaptive-thinking model may skip the thinking block on such turns. Claude Fable 5.1 often does so at its default effort, which can leave a set of brief exchanges with no thinking anywhere. Please also confirm that the harness does not strip thinking before sending, since that would give the check nothing to verify.

**Comment 4: reword the conclusion.** If the widget's production conversations really contain little thinking, say so. A suitable sentence is: "Exposure is low because few turns replay thinking." That describes the traffic, and it must not be presented as a pass for the harness.